Some jobs need a longer response than the 128K output tokens that Claude Haiku 5.5 allows on the synchronous Messages API. Up to 300k output tokens are possible from this model under two conditions. The request has to go through the Message Batches API, and it has to opt in to a beta feature. The opt-in is the beta header `output-300k-2026-03-24`.